Eight months ago, a restaurant chain launched a Claude-based helper for store managers, with a packaged procedure for supply orders. It passed every test at launch and nobody has looked at it since. The ordering process has changed twice, and managers grumble that the answers feel out of date.

The procedure is an Agent Skill, a directory with a `SKILL.md` file, and deployed Skills need ongoing monitoring. That step of the enterprise lifecycle has three activities: tracking usage patterns, collecting feedback from users, and rerunning evaluations periodically.

The reruns matter because workflows and models evolve, and repeating the evaluation detects drift or regressions. The developer can schedule recurring runs of the Skill's test queries and give managers a way to report problems. Usage tracking needs application-level logging, since usage analytics are not currently available through the Skills API.